**How do I switch off the built-in tracing in the C# Anthropic.Bedrock client?**

There are two ways, and either one is enough. The tracing in question is the native OpenTelemetry support that the Anthropic C# SDK's Anthropic.Bedrock package gained in version 0.14.0 (2026-10-14). The first way is in code, by initializing the client with this option:

```csharp
OpenTelemetry = false
```

The second way needs no change to the client's initialization. Set this variable instead:

```
ANTHROPIC_OPEN_TELEMETRY=false
```

Both switches were introduced along with the tracing feature, so they are relevant from 0.14.0 onward. Should you later want the SDK's spans, remove the setting and add the `com.anthropic.sdk.csharp*` source to your tracer provider.